# Decision guide: getting quicker answers from Claude Code

**Which control should I reach for?**
Choose fast mode (`/fast`) if you want to keep the model's quality and accept a higher cost for lower latency. Choose a lower effort level if you can accept less thinking time, and with it potentially lower quality on complex tasks. For straightforward tasks where you want maximum speed, use the two together.

**I work on Opus 5.6 through the Anthropic API or a subscription plan. Does `/fast` help?**
Fast mode isn't generally available for Opus 5.6 there. The toggle can read **ON** while a selected Opus 5.6 continues at standard speed. If fast mode is what you want, run `/model claude-opus-5-5` to move to Opus 5.5.

**My organization uses Claude Console. Which model can run in fast mode?**
That depends on the organization's standing:

| Model | Condition for Console organizations |
| - | - |
| Opus 5 (fast mode in research preview) | Fast mode access must be provisioned |
| Opus 5.5 | Also depends on the usage tier |
| Fable 5.2 | Also depends on the usage tier |

**I only want it for one cloud session.**
Type `/fast on` inside that session. The setting ends with the session and doesn't become your default.

**Can I avoid typing commands in the browser?**
At claude.ai/code, the model menu on the message box includes a fast mode switch for turning it on and off. You see the switch when two things are true: your plan includes fast mode, and the model you selected supports it.